**Q: How much lifetime must be left on a root before I add it to an MCP tunnel in Claude Enterprise, and does the certificate option matter?**

It does matter. For any certificate authority (CA) certificate that you bring to a Claude Enterprise MCP tunnel, the baseline is that it's within its validity period. The **Your own CA** certificate option adds a stricter condition: more than 90 days of validity must remain. A root with 120 days left passes that test, while one with exactly 90 days left doesn't. The 90-day condition is specific to **Your own CA**, so under **Your own server certificate** only the baseline validity rule applies to the CA.